When CMEK content is preserved on Claude Platform, a record is written whether a person reviewing the content or an automated safety pipeline initiated it. That record appears in Access Transparency as a `cmek_preserve` event. Two of the codes that give the reason for a preservation are `csae_report` and `policy_violation_investigation`.